**Decision guide: which tool use topic solves your problem?**

Tool use on Claude Platform has several parts, and each addresses a different kind of problem. Match your symptom to the part below.

**"I need to tell Claude what my tool does."** This is tool definition. Defining tools covers three jobs: specifying each tool's schema, writing an effective description, and controlling when Claude calls your tools.

**"The inputs Claude sends must conform to my schema."** Use strict tool use. It enforces JSON Schema compliance on the tool inputs that Claude produces.

**"I am processing Claude's tool calls in my own code."** This is tool call handling. Your code parses the `tool_use` blocks that carry Claude's calls, formats `tool_result` responses to return the outcomes, and handles errors with `is_error`.

**"I want to decide whether tool calls can be parallel."** Parallel tool use is the relevant feature. Parallel tool calls can be enabled, and they can be disabled.

**"I do not want to write the loop."** The SDK tool runner runs tools when Claude calls them, handles the request/response cycle, manages conversation state and provides type safety and validation. It is available in the Python, TypeScript, C#, Go, Java, PHP and Ruby SDKs, and it is in beta. The Rust SDK has no tool runner, so Rust developers write the manual loop.

**"A person must approve calls first."** Choose the manual loop. It is the recommended route when you need human-in-the-loop approval, custom logging or conditional execution.